# Design note: token revocation in the MCP Inspector

When the MCP Inspector completes OAuth against a remote MCP server, two things result: tokens stored on disk, and a grant recorded at the authorization server that issued them. Deleting local tokens and revoking the grant are separate operations, and the Inspector ties them together under specific rules.

**Default behavior.** Clearing OAuth state in the web client or in the terminal interface (TUI) also revokes the grant at the authorization server, using OAuth token revocation as defined in RFC 7009. The per-server setting **Revoke tokens on clear** governs this: when it is off, clearing does not revoke.

**Telling the user.** The web client's clearing controls ask for confirmation first, and the confirmation says whether the grant is going to be revoked too.

**Finding the endpoint.** Revocation relies on the authorization-server metadata that the OAuth flow stored. Metadata obtained through discovery, the step where the Inspector fetches endpoints and supported grants after a `401` response, counts as part of that stored metadata.

**The issuer rule.** The *issuer* is the authorization server that minted a token. A revocation request sends the token to the endpoint, so the Inspector revokes a grant only where it can show that the endpoint belongs to the issuer that minted the grant.

**The mismatch case.** A stored token may be bound to a different issuer than the one that owns the revocation endpoint. The Inspector still clears that token, skips the revocation, and reports that the token was cleared but not revoked. It does this in preference to handing the token to a server that never issued it.